UKG Bryte, a Claude marketplace plugin for UKG HR and workforce data, can read information about the people in an organization. Its read access covers the employee directory, employment details, work locations, work email, reporting lines, team rosters and org charts. These records are retrieved with the user's own UKG sign-in, and only the ones that the user's UKG permissions allow are visible.